**Q: In the Pull Request Review Crew example, I assume a final AI agent decides which review findings are valid?**

No, plain code decides what stands. The Pull Request Review Crew, a quickstart in the GitHub repository anthropics/claude-quickstarts, is a crew of agents on the Claude Agent SDK that reviews each pull request. It splits code review into steps (find, prove, fix and review), each with its own agents and prompts. The deciding rule sits in code rather than in an agent: every finding needs a failing test that the crew's code runs, and every fix must pass that test.